`agent_paused` is the value of `error.details.error_code` in the `400` error that a self-hosted Claude Managed Agents server returns during an agent's pause. New sessions, messages and tool confirmations receive it. New sessions of a coordinator that lists the paused agent as a subagent receive it too. Tool results are treated differently: the server keeps accepting them, unless the same request also has an interrupt.